An Agent Skill's `description` field should always be written in third person. The description is injected into the system prompt, and an inconsistent point of view there can cause problems with Claude discovering the Skill. "Processes Excel files and generates reports" is a good description in this respect. The first-person "I can help you process Excel files" should be avoided, and so should the second-person "You can use this to process Excel files".